**Briefing: Triage for Zoom Meeting SDK Failures**

The Meeting SDK runbook in the partner-built Zoom plugin, published in Anthropic's knowledge-work-plugins repository, pairs a short decision tree with a set of quick probes. The tree links a symptom to the areas to examine, and the probes are fast tests of the running app.

Three symptoms appear in the tree:

- **A join that fails quickly** is attributed to a signature payload mismatch or an expired signature.
- **Intermittent load issues** are attributed to cross-origin isolation or to interference from a browser extension.
- **A black or blank UI** calls for a look at CSS/z-index, at a possible mismatch of integration mode, and at field hygiene in the join payload.

The probes are also three in number. The signature endpoint, the server route that supplies the join signature, should return JSON containing a non-empty signature. The join call should return actionable SDK errors and not generic 404 HTML. The browser console should show no obvious mixed-content or CORS blocks.

The runbook also has a check on routing and base paths. The frontend must be able to reach the signature endpoint, and a same-origin proxy is the recommended arrangement. Deployments that live under a subpath need extra attention: the runbook says to verify the fetch URLs and the reverse proxy rewrites in that case.